**Q: I've got an external storage entry on our Anthropic organization and want to activate it from a Go program. Is there a dedicated call for that?**

Yes. The Anthropic Go SDK has a separate beta method, `client.Beta.Organization.ExternalStorage.Activate`, with its own endpoint. It activates an external storage entry with POST /v1/organizations/external_storage/{external_storage_id}/activate.

Give it a context, the external storage ID as a string, and an `anthropic.BetaOrganizationExternalStorageActivateParams` body:

```go
// body is an anthropic.BetaOrganizationExternalStorageActivateParams
storage, err := client.Beta.Organization.ExternalStorage.Activate(ctx, externalStorageID, body)
```

On return you have a `*anthropic.BetaExternalStorage` and an `error`. That is the same result type as the service's `New`, `Get` and `Update` methods. `Update` posts to the entry's path without the `/activate` suffix.